A content strategist reviewing a colleague's Python code spots two styles written into a planning prompt and objects that every product will end up with the same pair of drafts. The lines come from `ORCHESTRATOR_PROMPT` in the Claude Cookbook's orchestrator-workers recipe:

```
<type>formal</type>
<type>conversational</type>
```

Those entries, each inside its own `<task>` block, serve as format examples. The orchestrator, the LLM that plans subtasks for worker LLMs, is told to break the task into 2-3 distinct approaches and decides at runtime what they are.

The recipe's sample run, whose code sets the model to `claude-sonnet-5-5`, shows this. For an eco-friendly water bottle description, the orchestrator produced three approaches of its own: `technical-specifications`, `lifestyle-emotional` and `benefit-practical`. Neither `formal` nor `conversational` appeared. The strategist can leave the examples in place to show the XML structure, and downstream code should read each result's `type` value without assuming particular names.